**`timeout` vs `streamIdleTimeout`: what does each control?**

*Both are options in the Anthropic TypeScript SDK. Streaming only, for my use.*

They cover different phases. On a streaming request, and on a file download, `timeout` limits only the wait for the response headers. It does not end a stream that has started.

From that point `streamIdleTimeout` applies. It concerns silence rather than total duration: by default, a started stream fails after 5 minutes with no data. The option takes milliseconds, or `null` for no limit, and is set on the client or on a request.

```typescript
import Anthropic from "@anthropic-ai/sdk";

const client = new Anthropic({ streamIdleTimeout: 2 * 60 * 1000 });
```

Going above 5 minutes on Node.js takes an extra step, since `fetch` there has its own 5-minute limit that must be raised too.